**Sessions get their header for free. Why not this files call?**

*I create Claude Managed Agents sessions with the Anthropic TypeScript SDK and never touch headers. Next step is `client.beta.files.list({scope_id: session.id})`. Same treatment?*

No, that call is incomplete as written. The SDK attaches the beta header `managed-agents-2026-04-01` to `client.beta.sessions.*` calls by itself, but `client.beta.files` does not add it. Filtering a file listing by `scope_id` requires that header, so you supply it through the `betas` option:

```typescript
const files = await client.beta.files.list({
  scope_id: session.id,
  betas: ["managed-agents-2026-04-01"],
});
```

Here `session` is the Managed Agents session whose files you want to list. The Files API itself is out of beta and otherwise needs no beta header, so the explicit `betas` value is there for the `scope_id` filter.